**How to Set Up a MyChatBot Sales Agent from Claude**

The MyChatBot connector lets a business create its customer-facing AI sales agent from a Claude chat. These steps follow the process that MyChatBot's Claude marketplace listing describes.

1. **Connect.** You need a MyChatBot account. Connecting from Claude signs you in and can create an account for you on the spot. You do not need any API keys.

2. **Point Claude at your website.** Claude drafts three things for the agent: its name, its greeting and how it should sell.

3. **Review the card.** The draft arrives as a single card for your approval. According to the listing, nothing is created until you say so.

4. **Choose where customers reach the agent.** For your own site, add a chat widget; the tool is `create_website_widget`. Telegram, WhatsApp and Instagram each connect with one link, through `get_channel_setup_link_telegram`, `get_channel_setup_link_whatsapp` and `get_channel_setup_link_instagram`.

5. **Explain your policies.** Tell Claude your shipping rules and your returns policy. Claude turns them into an FAQ, and the sales agent quotes from that FAQ.

6. **Load your products.** Point the connector at a product feed and it imports the whole catalog. The imported catalog is indexed, searchable and filterable by the attributes that your customers ask about.